**I thought our Claude IP allowlist only mattered for people. Do the machines running a Claude Enterprise MCP tunnel need to be on it?**

They do. When an organization has a Claude IP allowlist, it also applies to the tunnel's connect tokens and setup tokens. The egress address of every cluster, host, or forward proxy involved has to be added, and the person who adds it must be an Owner, meaning the Owner or Primary Owner role. A missing address shows up in one of two ways: setup fails with 403, or the tunnel client writes `HTTP 403 Forbidden` to its log. Collect the egress addresses before deploying and give them to an Owner.